**APIs under `mail:read` and `mail:read:admin`**

`mail:read` and `mail:read:admin`, two classic Zoom OAuth scopes for Mail, are associated with the same 16 APIs in the Zoom plugin's classic scopes reference (`anthropics/knowledge-work-plugins`). Both cover listing and getting emails, email threads, draft emails, labels, email filters and mailbox delegates. They also cover getting an email attachment, getting the mailbox profile, getting the vacation response setting and listing the history of events for the mailbox.